**Stale and unfinished toolpaths**

An old toolpath can pass for a fresh one in Fusion, since a parameter edit leaves the existing path in place without invalidating it. The Claude for Manufacturing plugin's CAD adapter reference prevents this by calling `clearToolpath` ahead of regeneration. Knowing when generation is done is a second trap, handled by polling two properties of the operation:

```
op.isGenerating
op.hasToolpath
```

Polling replaces waiting on the return, because the reference found the future from `generateToolpath` unreliable.